An inbox triage assistant reads messages through a tool that the developer's own app runs, and those messages often contain links from strangers. The developer wants Claude to open links that the user types, but not links that merely arrive inside an email.

Claude's web fetch tool normally accepts URLs from user messages, client-side tool results and earlier web search or web fetch results. A client-side tool is one the application executes itself, such as this mail reader. The `url_sources` parameter removes that source:

```json
{
  "type": "web_fetch_20250910",
  "name": "web_fetch",
  "url_sources": {
    "client_tool_results": { "type": "none" }
  }
}
```

With this Messages API definition, Claude doesn't fetch URLs that appear only in client-side tool results. It is one measure against data exfiltration. Residual risk remains when untrusted input meets sensitive data, so web fetch should be used only in trusted environments or with non-sensitive data.